**Once `build-connector` hooks up an unlisted tool, it's treated like the other optional connectors in the cash flow forecast, right? No special rules?**

Yes. In Anthropic's cash-flow-snapshot skill, part of the Small Business plugin, `build-connector` is what Claude is told to offer when an owner wants a tool that isn't connected or listed; it checks the connector directory first and otherwise connects through Zapier. After that connection exists, the tool joins the skill like any other optional connector, under the same approval gates. For cash-flow-snapshot, the skill states that it is read-only and has no approval gate before generating the forecast.